The social media coordinator for a community theater has a mixed to-do list before opening night. A poster needs a different shape, a cast photo has a cluttered backdrop, a rehearsal clip runs too long, and the theater's logo should sit on top of several images. She asks whether one tool in Claude can handle changes this varied for media kept in Cloudinary.

The transformations skill in the Cloudinary plugin for Claude, which builds and validates Cloudinary delivery URLs from natural language, supports each kind of change. It covers resize and crop modes, format and quality optimization, effects such as background removal and generative fill, video trimming, overlays, and more. Her poster falls under resize and crop, the cast photo under background removal, the clip under video trimming, and the logo under overlays. She describes each change to Claude in plain words.